The Claude Enterprise MCP tunnel leak response has two triggers. One is finding a setup token or a connect token somewhere that other people can read it. The other is suspecting that someone copied one, even with nothing confirmed. Either trigger is sufficient, and an Owner (Owner or Primary Owner) starts right away on the tunnel's page, which opens from **Organization settings > Tunnels** in claude.ai.